"Build faster with Claude on Google Cloud", the technical webinar series from Anthropic and Google Cloud, has on-demand webinars about building agents with Claude on Vertex AI, which is part of Google Cloud. Three of them are "Building agents with Claude on Google Cloud's Vertex AI", "Deploying multi-agent systems using MCP and A2A with Claude on Vertex AI", and "Building with Advanced Agent Capabilities for Claude on Vertex AI".